# What crosses over in a claude.ai import to Claude Desktop on 3P

Claude Desktop on third-party (3P) is the mode in which the app runs against an organization's own inference provider. Its import wizard, which an administrator must turn on first, can copy a person's claude.ai history into the app. The copy has definite boundaries.

The first boundary is ownership. An export holds the importing user's own conversations, projects, and memory. Content that belongs to other members of the same workspace is not part of it.

Chats and projects make the trip. Imported chats are listed in the sidebar, and imported projects are listed on the **Projects** page. Custom instructions are held back at first: Claude Desktop displays them on the project's page, and they take effect only after the user reviews and accepts them.

Things that Claude produced arrive as files. For each artifact Claude created in a conversation, and each file Claude wrote with its file-creation tool, the import stores the final version among that conversation's output files. Earlier versions are dropped. A size limit also applies: beyond it, the remaining artifact content of a conversation is left out, and the conversation states that this happened.

Things that the user uploaded do not arrive. Under a claude.ai security policy, a member's own export never carries the contents of project knowledge files or conversation attachments. The policy covers both import paths, **Sign in to claude.ai** and **Choose a downloaded file**. A message that referred to an attachment is still in the imported chat, but the attached file is absent. File contents appear in only one kind of export, the organization-level export, and a workspace owner is the only person who can request it.